**Method 1 and Method 2 for supplying search results**

Method 1 and Method 2 name the two ways to give Claude `search_result` blocks, the citable content blocks of the Claude Messages API. In Method 1, a custom tool returns them, which suits real-time searches and dynamic RAG (Retrieval-Augmented Generation). In Method 2, the application writes them straight into the user message, which suits content it has already fetched. One conversation can use both. Managed Agents supports only the first, as it accepts search results in tool results alone.